Refusal, fallback and fallback credit are three Claude Platform terms that build on one another. A refusal is the response to a refused request. Fallback lets another model take over that request, either server-side through the `fallbacks` field or client-side through SDK middleware. Fallback credit is redeemed by a retry that uses the refusal's credit token, under conditions on when a token is present and what the retry must match.